`ON_WORK_HOOK` is the variable that lets your own program decide each session's sandbox policy in the NVIDIA OpenShell demo for Claude Managed Agents in anthropics/claude-quickstarts. Without it, every session gets the same `policy.yaml`. Set it to your program before running `./start.sh`. The host script `on-work.sh`, which handles each claimed work item, then invokes the program at four points: `admit`, `policy <file>`, `verify <file>` and `start`. The poller's IDs are in the program's environment, and the environment key is already gone by then.